The **Beta** badge on an MCP tunnel's page in claude.ai marks it as a research preview tunnel. A **Beta token** on the page, or a missing **Connect tokens** section, means the same thing. For such a tunnel, the Claude Enterprise steps for correcting a wrong tunnel domain or ID are valid only on release 3.0.0 or later. An install on an older release either upgrades from research preview or turns to its Anthropic account team.